Yusuf runs a nightly report generator. He wrapped his agent call in a retry block that swaps in a different model name whenever the first model fails, and the wrapper keeps growing.

The TypeScript Agent SDK has an option for this case. `fallbackModel`, set in the options for `query()`, names the model to use if the primary model fails. It defaults to `undefined`. Its type is `string`, not an array, but it accepts a comma-separated list, so several backups fit in a single value. The number of models in such a fallback chain has a cap.

```typescript
import { query } from "@anthropic-ai/claude-agent-sdk";
import { backupModels } from "./config"; // his own array of model names

for await (const message of query({
  prompt: "Write the nightly report",
  options: { fallbackModel: backupModels.join(",") },
})) {
  console.log(message);
}
```

With only one backup, Yusuf passes that model's name alone.